A tool call in Claude Managed Agents on Amazon Bedrock (beta) that is held up by an `agent.mcp_elicitation` event, meaning its MCP server needs a person to act, stops waiting in one of two ways. If a `user.interrupt` reaches the thread, the call finishes with an error result and any later answer goes unapplied. Otherwise the client displays the request to the person and follows up by sending the answer, which is a `user.mcp_elicitation_response` event.